# Code review: porting tool runner setup from C# to Go

This change moves a small Claude Opus 5.6 agent from the Claude C# SDK to the Claude Go SDK. Both versions use the beta tool runner, which runs tools when Claude calls them. The tool variables were defined earlier in each program.

The C# original:

```csharp
using MessageCreateParams = Anthropic.Models.Beta.Messages.MessageCreateParams;
using InputSchema = Anthropic.Models.Beta.Messages.InputSchema;
using Model = Anthropic.Models.Messages.Model;

var runner = client.Beta.Messages.ToolRunner(
    new MessageCreateParams
    {
        Model = Model.ClaudeOpus5_6,
        MaxTokens = 1024,
        Messages = [new BetaUserMessageParam { Content = "What's 15 + 27?" }],
    },
    [getWeatherTool, calculateSumTool]
);

await foreach (var message in runner)
{
    Console.WriteLine(message);
}
```

The Go port:

```go
runner := client.Beta.Messages.NewToolRunner(
	[]anthropic.BetaTool{getWeather, calculateSum},
	anthropic.BetaToolRunnerParams{
		BetaMessageNewParams: anthropic.BetaMessageNewParams{
			Model:     anthropic.ModelClaudeOpus5_6,
			MaxTokens: 1024,
			Messages: []anthropic.BetaMessageParam{
				anthropic.NewBetaUserMessage(anthropic.NewBetaTextBlock("What's 15 + 27?")),
			},
		},
	},
)

for message, err := range runner.All(ctx) {
	if err != nil {
		log.Fatal(err)
	}
	fmt.Println(message)
}
```

**Argument order: correct.** C#'s `ToolRunner` receives the request parameters and then, separately, the runnable tools. Go's `NewToolRunner` reverses this and expects the `[]anthropic.BetaTool` slice up front.

**Parameter nesting: correct.** Where C# sets `Model`, `MaxTokens` and `Messages` on `MessageCreateParams`, Go puts them in `BetaMessageNewParams`, inside `BetaToolRunnerParams`.

**Type names: correct.** The C# file's aliases point `MessageCreateParams` and `InputSchema` at the `Anthropic.Models.Beta.Messages` namespace, while `Model` resolves to `Anthropic.Models.Messages.Model`, outside the beta namespace. In the Go code, the model constant is `anthropic.ModelClaudeOpus5_6`.

**Iteration: correct.** The C# runner is consumed with `await foreach`. The Go runner is consumed through `runner.All(ctx)`, which supplies an `err` beside every message, and the port checks it on each pass.